A review-queue supervisor at an ad network finds her queue full of mountain and beach photos. Each is held because "does anyone look under 25?" had no answer, since nobody is in the picture.

The Claude Cookbook guide "Content policy enforcement with Claude" avoids this by gating judgment rules on their precondition. In its pipeline, a model-judged field such as `depicted_person_apparent_under_25` is null when no people appear, and a null evaluates to unknown, which routes to review. The guide's synthetic rule pairs the judgment with a plain fact:

```json
{"all": [
  {"field": "people_depicted", "op": "eq", "value": true},
  {"field": "depicted_person_apparent_under_25", "op": "eq", "value": true}
]}
```

For a landscape, `people_depicted` is false, so the rule evaluates clear. When people are present and their apparent age is indeterminate, the null judgment leaves the rule unknown, and the creative goes to a reviewer unless another rule fired.